**Questions and answers: test runs and findings in Qlane**

*What is being run?*
Qlane, a connector in the Claude marketplace, runs an app and tests it in a real browser. A test run is one round of that testing.

*When does a run begin?*
Qlane's listing gives two occasions. A run starts on a pull request, which is a proposed set of code changes to a repository. A run also starts whenever the user asks for one, so a pull request is not required.

*What can a user learn once a run has finished?*
The connector lets the user read what the run found, case by case. For each test case that failed, the user sees what went wrong, gets the steps to repeat it, and can look at its evidence.

*Which tools read runs and findings?*
Five of the connector's listed tools belong to this job:

- `list_test_sessions` and `get_test_session`, for test sessions
- `get_test_result`, for a test result
- `get_qa_baseline`, for a QA baseline, the process that explores the app and writes its test cases
- `list_defects`, for defects

*How might this look for a team reviewing a change?*
A developer opens a pull request and a Qlane run starts on it. Suppose one case fails. The reviewer reads the description of the failure, follows the listed steps to repeat it, and checks the attached evidence. After a fix, the reviewer can ask for another run.